**Investigating a three-day incident and I want Claude usage minute by minute. How should I set up the requests?**

Split it into three or more calls. With `time_bucket_width=1m`, a request to the Usage and Cost Analytics API (beta) can span 24 hours at most, down from the usual 31 days. Each call must also include `ending_at`, which becomes required whenever `time_bucket_width` is set, whether to `1m`, `1h`, or `1d`. One day looks like this:

```
GET /v1/organizations/analytics/usage?starting_at=2026-09-01T00:00:00Z&ending_at=2026-09-02T00:00:00Z&time_bucket_width=1m&order_by=time
```

Use each call's `ending_at` as the next call's `starting_at`. If hourly detail is enough, `time_bucket_width=1h` covers all three days in one request. Include the `anthropic-beta: analytics-usage-cost-2026-08-24` and `anthropic-version` headers.